**How would the AI version of the finance labeler in the email-agent demo avoid tagging emails when Claude isn't sure?**

It checks a confidence score. In the email-agent demo (`anthropics/claude-agent-sdk-demos`), the Finance Email Labeler's AI-powered TypeScript option, marked as applying "when callAgent is implemented", labels an email only when `isFinance` is true and `confidence` exceeds 0.8:

```typescript
const analysis = await context.callAgent({
  prompt: `Analyze this email and determine if it's finance-related:
           From: ${email.from}
           Subject: ${email.subject}
           Body: ${email.body}`,
  schema: {
    type: "object",
    properties: {
      isFinance: { type: "boolean" },
      category: { type: "string", enum: ["invoice", "payment", "statement"] },
      confidence: { type: "number" }
    }
  }
});

if (analysis.isFinance && analysis.confidence > 0.8) {
  await context.addLabel(email.messageId, "Finance");
  await context.addLabel(email.messageId, analysis.category);
}
```

A passing email gets two labels: "Finance" and its category, which is `invoice`, `payment` or `statement`.